# Worked example: a VS Code developer tracks her Claude Code sign-in date

Priya uses Claude Code 2.1.347 in VS Code. Her company manages it from the Enterprise Admin Console, and she reaches the company's gateway by signing in through its identity provider.

**Why she saw no warning.** A teammate mentions that his terminal showed `Your organization sign-in expires in 3 days`. From version 2.1.347, Claude Code warns during the last 7 days of an organization sign-in. The warning appears on the start screen of interactive terminal sessions, and `claude -p` with text output prints a stderr line that begins `Warning: your organization sign-in expires`. The VS Code chat tab displays nothing, so Priya has to look the date up herself.

**Finding the date.** She opens a terminal and runs:

```bash
claude auth status --text
```

A job of hers built on the Agent SDK or JSON output would instead get the date from `credential_expires_at` in any result message.

**Path A: she renews early.** Before the end date, she runs `claude auth login` and selects her organization.

**Path B: she lets the date pass.** Claude Code no longer starts, and she has two sign-ins to restore. First she signs in to the organization again. Then she handles the gateway, because the end of an organization sign-in also removes the sign-in to a gateway or Amazon Bedrock proxy, or an in-app Google, Workforce Identity, or Entra ID sign-in. Her teammate in the terminal would type `/login` in Claude Code. Priya is a VS Code user whose sign-in goes through an identity provider, so she runs this in a terminal:

```bash
claude auth login --organization-gateway
```

VS Code users who sign in through Google or Microsoft Entra ID use the same command.